**Checking a new runner image before production**

Suppose a Team or Enterprise organization has rebuilt the runner image for its Claude Code self-hosted environment (a public beta feature) and wants evidence that the image, its git access and its custom tools work before promoting the change. The way to get it is to point a script at a separate test environment and have it hold a two-message exchange: start a session, collect the answer, post a follow-up, collect that answer too. This scripted exchange is the CI smoke test for a self-hosted environment.